Catching performance bottlenecks before they slow production, rather than profiling after something has gone wrong, is the goal of an Anthropic article from October 6, 2025. It names two tools for the job: Claude.ai, used in a browser, and Claude Code, used in a terminal. The piece appears on claude.com under the Claude Code product label with the title "Optimize code performance quickly."